**Q: I manage engineers and want company-wide numbers rather than one project's result. What did Wiz see beyond its library migrations with Claude Code?**

Anthropic's Wiz customer story gives two figures for the wider engineering organization at the cloud security company. First, Wiz's top 100 contributors saw a 1.5x increase in merged PRs (pull requests) after adopting AI coding tools. That number applies to the top 100 contributors, and the story ties it to AI coding tools in general. Second, more than 90% of Wiz's engineers use Claude Code as part of their daily workflow.